**A refresh token on an active connection means unlink, then approve**

A refresh token exists on an active Linked billing connection if the customer approved `offline_access`. Its presence sets the order for linking that customer again: unlink them, and then have them approve. Losing your copy of the refresh token changes nothing, since the connection still counts as having one. This rule is part of Claude Platform OAuth, a beta service.